**Q: How many tokens are involved when an Azure workload talks to Claude through Workload Identity Federation? I keep seeing two mentioned and losing track.**

Two, from two different issuers. Microsoft Entra ID issues the first one, a JSON Web Token (JWT) for your Azure workload's identity. Your workload sends that JWT to Anthropic at `POST /v1/oauth/token`, and Anthropic returns the second one: a short-lived access token that starts with `sk-ant-oat01-`.

Each has one job. The Entra JWT is what you present in the exchange, and the Anthropic access token is what authenticates your Claude API calls. This swap is the runtime step of Workload Identity Federation (WIF), and it has the same shape on every Azure platform.